An esports tournament platform routes Claude telemetry to one collector, with a different URL path for each team. A small bot posts a chat message when a destination changes and names the team by reading the path. Lately the bot can't work out any team.

The bot reads the Compliance API Activity Feed, and the feed's records changed on December 16, 2026. From that date, `platform_telemetry_destination_created` and `platform_telemetry_destination_updated` activities recorded only the scheme, host, and any port of each destination URL, such as `https://collector.example.com`. The path that the bot relied on is no longer in new activities.

Older records weren't rewritten: activities recorded before the change keep the whole URL. The bot's parser should accept both the long and the short form, and it needs some signal other than the path to identify a team in newer activities.